**Which URL path do the data handling terms for fine-grained tool streaming cover? I'm annotating our request logs by route and want the label right.**

Label it `/v1/messages`. Fine-grained tool streaming, the Claude Platform feature that sends a tool's input to your client while Claude is still generating it, runs on the Messages API, and `/v1/messages` is the applicable endpoint for its data handling terms.

Two terms attach to that path. The feature is eligible for HIPAA readiness. It is also eligible for zero data retention, although restrictions apply to Covered Models. You switch the feature on inside the request body, by setting `eager_input_streaming` to `true` on a user-defined tool and enabling streaming.